# Decision guide: how much data the compose-outreach skill needs before drafting

The compose-outreach skill belongs to the Common Room plugin, a partner-built plugin in Anthropic's knowledge-work-plugins repository on GitHub. It instructs Claude in writing personalized sales messages from signals, meaning facts about a target such as product activity, community activity, job postings, news or funding. How Claude should proceed depends on how much data comes back.

**Did Common Room return strong signals?** In that case the skill tells Claude to use them and skip web search, unless the user asks for external hooks.

**Did Common Room return little?** The skill describes this case as no activity, no scores and no Spark, where Spark is the contact summary (`sparkSummary`) covering persona, background and influence. Web search then becomes the source of personalization.

**Did web search also return little?** Claude is told not to draft anything. The skill gives it three things to do in place of drafting:

1. Show only what was found.
2. Say what is missing.
3. Ask the user for context from prior conversations, or for a reason to reach out now.

Two rules in the skill's sparse-data guidance limit what Claude may write and offer. The first reads: "Never reference a signal that Common Room or web search didn't return". The second concerns enrollment, the step that adds a contact to a sequence and sends real outreach on that sequence's schedule. Claude should not offer enrollment unless it has a real hook, which is a signal picked as the basis for the message.